**Same cloud, different client: comparing the AWS and Google Cloud routes in the Anthropic C# SDK**

Naming the cloud vendor is not enough to pick a C# client for Claude. AWS leads to three clients, and Google Cloud leads to two packages.

On AWS, the first split is between Amazon Bedrock and Claude Platform on AWS. Bedrock lives in the `Anthropic.Bedrock` package and splits again by endpoint. Claude Platform on AWS has its own package, `Anthropic.Aws`.

| Route | Client | Configured with |
| --- | --- | --- |
| Bedrock, `bedrock-mantle` endpoint | `AnthropicBedrockMantleClient` | Optional `MantleAwsClientOptions` object |
| Bedrock, `bedrock-runtime` endpoint (`InvokeModel` API) | `AnthropicBedrockClient` | `AnthropicBedrockCredentialsHelper.FromEnv()` or explicit credentials |
| Claude Platform on AWS (beta) | `AnthropicAwsClient` | `WorkspaceId` on the client, or the `ANTHROPIC_AWS_WORKSPACE_ID` environment variable |

One naming trap deserves attention. `MantleAwsClientOptions` has "Aws" in its name, yet it is the config object for the Bedrock Mantle client in `Anthropic.Bedrock`.

On Google Cloud, the split follows who manages the service. Claude Models on Google Cloud (Google managed) uses `Anthropic.Vertex`. Claude Models on Google Cloud (Anthropic managed) uses `Anthropic.GoogleCloud`, whose client is `AnthropicGoogleCloudClient`. That client resembles `AnthropicAwsClient` in two ways: it is in beta, and it takes a workspace ID. The ID goes in `WorkspaceId` on an optional `GoogleCloudClientOptions` value, or in the `ANTHROPIC_GOOGLE_CLOUD_WORKSPACE_ID` environment variable.

The remaining supported platform, Microsoft Foundry, has a single package named `Anthropic.Foundry`.